**Where do I enable Claude Tag read-only mode?**

*Can't find it. Who turns it on, and where?*

An organization owner does it in claude.ai. Have them open Claude Tag's **Slack** page, go to the **Advanced** tab, and turn on the setting named **API / Terraform read-only mode**. The direct link is:

```
https://claude.ai/admin-settings/claude-tag/channels/slack?scopeTab=advanced
```

If you aren't an owner, send that link to someone who is. Once the setting is on, claude.ai and Slack refuse most manual changes to Claude Tag, while your scripts or Terraform configuration keep working through the Claude Tag API. That API is a beta offered only to Claude Enterprise organizations.